High marks on a bug-fixing eval for a Claude API agent can be misleading if the prompts tell the agent which test fails or which file to open. Quoting the telling log line has the same effect. In each instance the searching was done by the case author, so the eval measures reading a clue instead of finding one. Claude Platform's eval health checklist catches this with its check on agentic cases, titled "symptom, not investigation."